# Porting guide: moving a fast mode fallback to Claude in Microsoft Foundry

A developer whose fast mode request hits a rate limit has two options: wait while the Anthropic SDK retries automatically, or catch the error and resend at standard speed. On the Claude API, the second option means dropping `speed: "fast"` from the Messages API request, as this Python helper does:

```python
client = anthropic.Anthropic()


def create_message_with_fast_fallback(max_retries=0, max_attempts=3, **params):
    try:
        return client.with_options(max_retries=max_retries).messages.create(**params)
    except anthropic.RateLimitError:
        if params.get("speed") == "fast":
            del params["speed"]
            return create_message_with_fast_fallback(max_retries=max_retries, **params)
        raise
    except (
        anthropic.APIStatusError,
        anthropic.APIConnectionError,
    ) as error:
        if isinstance(error, anthropic.APIStatusError) and error.status_code < 500:
            raise
        if max_attempts > 1:
            return create_message_with_fast_fallback(
                max_retries=max_retries, max_attempts=max_attempts - 1, **params
            )
        raise
```

**What must change.** On Microsoft Foundry the deployment determines the speed. Fast mode has separate model IDs ending in `-fast`, such as `claude-opus-5-5-fast` for Claude Opus 5.5, and requests leave `speed` out. The `RateLimitError` branch above looks for `"fast"` in `params`, finds nothing, and raises. Rewrite that branch so it retries on a deployment of the standard model.

**What the rest of the helper does.** The second branch has no dependence on speed. A status error below 500 is raised straight away. Any other status error, or a connection error, triggers a recursive call with one fewer attempt, as long as `max_attempts` is above 1.

**What to budget for.** Falling back from fast to standard speed misses the prompt cache, because cached prefixes are not shared between speeds.